**Worked example: from a bare Linux machine to the nf-core demo pipeline**

A researcher with a Linux workstation that uses `apt-get` wants to run Nextflow with Docker. She follows the installation guide in the nextflow-development skill of Anthropic's bio-research plugin.

Her first step is Nextflow. She pipes the installer from get.nextflow.io into bash, moves the binary it produces into `~/bin/`, and puts that folder on her PATH so the shell can find the command:

```bash
curl -s https://get.nextflow.io | bash
mv nextflow ~/bin/
export PATH="$HOME/bin:$PATH"
```

Docker is next. The Linux instructions update the package lists and install `docker.io`, enable and start the Docker service, and add her account to the `docker` group:

```bash
sudo apt-get update && sudo apt-get install docker.io
sudo systemctl enable --now docker
sudo usermod -aG docker $USER
```

At this point the guide tells her to log out and back in, and she does. The same pair of actions, running `sudo usermod -aG docker $USER` and then logging out and back in, appears again among the guide's common issues as the fix for a Docker "permission denied" problem. If she met that error later, she would return to this step.

With both pieces in place, she verifies the installation by running the nf-core demo pipeline. The `-profile test,docker` argument and the `--outdir test_demo` option are taken directly from the guide, and the second command lists the contents of the output directory:

```bash
nextflow run nf-core/demo -profile test,docker --outdir test_demo
ls test_demo/
```